A bootcamp instructor plans to show her students how to turn a complaint about Claude Code into a rule, and she wants to tell them in advance what will happen on screen. The `/hookify` command, from the hookify plugin in Anthropic's anthropics/claude-plugins-official repository, lays out four steps for Claude to follow.

First, Claude gathers behavior information, either from the command's arguments or from an analysis of the conversation. Second, it presents the findings to the user and asks questions about them. Third, it generates a rule file for each confirmed behavior. Fourth, it creates the files and confirms what was made.

The order tells her students where they come in: the user is asked at step two, so they select behaviors and actions before any rule file is written.